`commerce_common/streaming.py` lists the event types that the merchant agent's Messages API runtime yields in Anthropic's `commerce-agents` repository. Among them, `ui` events carry validated, enriched payloads, and `ui_partial` events carry a component while its call is still streaming. A `change_update` event carries a change's whole record each time the change moves, and a successful `stage_*` call also sends the preview card. The `progress` event carries the status lines of the analysis delegate for as long as the `run_analysis` tool is running.